**Review of a rollout plan: moving Claude Desktop 3P to the Enterprise Admin Console**

An IT team drafted a plan to manage Claude Desktop 3P from the Enterprise Admin Console, where Anthropic hosts the configuration. The reviewer's comments follow each item.

**Plan: "Let people sign in on Monday and sort out the old configuration afterward."**
Reverse the order. These devices already have a Claude Desktop configuration, so prepare to migrate them before anyone signs in. The app can bring earlier work along, and your inference provider determines whether that happens by default.

**Plan: "Leave the existing MDM profile as it is."**
Inspect it first. A Claude Desktop MDM (mobile device management) profile on these devices should set only app-behavior keys and `forceLoginOrgUUID` by the time the first user signs in.

**Plan: "The console will hold every laptop to our settings."**
It won't do that alone. Decide which device, network, and provider controls you want, and add them before the first sign-in.

**Plan: "Support staff share one computer login on the shift workstation."**
Give each person a separate login. Members who share a computer login see each other's conversations.

**Plan: "No single sign-on yet, so turn on Member invites and approve new members automatically."**
**Member invites**, under **Organization settings > Organization and access**, is available without single sign-on. The plan also restricts contractors with permission policies, though, so **New member approval** must not be **Approve automatically**. A restricted contractor could otherwise leave the Claude organization, come back in no group, and get the organization-wide settings.